OWT, the consulting firm that partnered with telemedicine provider Medgate, integrated Claude Code into Medgate's development workflows during a three-month pilot, with a focus on core implementation processes. The team used Claude Code to translate detailed healthcare specifications into working features. Anthropic's case study reports that this reduced development time from weeks to days.